**Q: Do I need ngrok or some tunnel running before any Claude client can talk to my local MCP server?**

Not for Claude Code. It connects to a `localhost` server directly, so with Claude Code installed and signed in you can test a lazy-auth server, one that asks for sign-in only on protected tools, before setting up a tunnel. From your server's project folder, add the server and check the connection:

```bash
claude mcp add --transport http authtest http://localhost:3000/mcp
claude mcp list
```

The list shows `authtest: http://localhost:3000/mcp (HTTP) - ✔ Connected` with no sign-in, because connecting and listing tools never reach the authentication gate. When you're done testing, run `claude mcp remove authtest`. A tunnel becomes necessary once you add the server to Claude as a custom connector.